Instant context for developer tools, with the developer staying in flow, is the outcome claimed on one Claude Marketplace listing in the words "Your tools get instant context, you stay in flow." The claim is paired with the removal of manual work: reproduction steps are not hand-typed, stack traces are not copied and pasted, and a screen share is not needed. The listing that makes this claim is Jam's, and it credits these effects to Jam's MCP.